**In a shell script using Anthropic's `ant` CLI, what replaces the AWS client object that the SDKs use for Claude Platform on AWS?**

Two environment variables replace it, because the CLI has no client to construct. With `AWS_REGION` and `ANTHROPIC_AWS_WORKSPACE_ID` both set, `ant` commands go to Claude Platform on AWS. The exception is `ant beta:worker`, which these variables do not redirect.

```
export AWS_REGION="..."
export ANTHROPIC_AWS_WORKSPACE_ID="..."
ant auth status
```

The last line matters. When the workspace ID is missing, `ant` doesn't throw, so a script can run without errors while the setup is incomplete. Running `ant auth status` after the exports lets you confirm the configuration before the real commands execute.